**`amazon-bedrock-retention-storage-validation/*` and the platform's permissions**

`amazon-bedrock-retention-storage-validation/*` is the only S3 path on which an end customer grants object access to its platform when the customer holds the Enterprise Frontier Safeguards (EFS) bucket and KMS key on Amazon Bedrock. The platform is the company serving Claude to that customer. Its AWS role receives `s3:GetObject` and `s3:PutObject` on that path, along with `kms:GenerateDataKey` and `kms:Decrypt` on the key. This access lets the platform save the bucket on the customer's Bedrock project.